**A gateway that refuses permanent keys**

A logistics company runs a route-planning agent on a self-hosted Claude Managed Agents server. Model calls pass through the company's own model gateway, and that gateway accepts only tokens that expire quickly. An engineer has been pasting a fresh token into an environment variable by hand whenever the old one stops working.

The server can fetch these tokens itself. With `inference.provider` set to `gateway`, set `inference.credentials.supplier` to `oauth_exchange` in the server's settings file and restart the servers.

Each token then arrives in two steps. First, the server calls an HTTP callback that the company builds. That callback returns an assertion, which is a signed statement and usually a JSON Web Token (JWT). Second, the server trades the assertion at the company's OAuth token endpoint for an access token. That access token is what the server sends to the gateway.